The project-artifact skill, from anthropics/claude-plugins-official, maps pull requests to workstreams using the project's branch or PR-title conventions together with the tracker's milestones. Examples of such conventions are a branch named `<user>/abc-12-...` or `(ABC-12)` appearing in the PR title. When a PR has no confident match, Claude places it in a catch-all row and notes the basis, rather than assigning it to a guessed workstream.